**Zoho Billing MCP connector: it can write as well as read, as long as permissions allow it. Correct?**

Correct, and the condition matters. The listing for the Zoho Billing connector in the Claude marketplace states: "With the required permissions, it can create, update, and manage billing operations and records." Creating new records and updating existing ones are therefore within what the connector can do, but the listing ties those abilities to having the required permissions. An AI assistant that uses the connector to change billing data through natural-language requests depends on those permissions being in place.